Finding `GoogleCloud` in an Anthropic SDK client name (lowercase in Go code) means the application uses Claude Models on Google Cloud (Anthropic managed). Ruby has `Anthropic::GoogleCloudClient`, PHP has `Anthropic\GoogleCloud\Client`, Java has `GoogleCloudBackend`, Go has `googlecloud.NewClient()` and C# has `AnthropicGoogleCloudClient`. These are the language-specific forms of the client named `AnthropicGoogleCloud`.